Zero truncated attempts were recorded for either model at the largest output limit on Anthropic's internal repository-task benchmark. There, Claude Opus 5.5 solved 68.9% of tasks ($5.94 USD per solved task, list prices) and Claude Fable 5.2 solved 78.2% ($24.52 USD). At 64,000 tokens, Claude Fable 5.2 lost 2% of attempts to the limit. Claude Opus 5.5 lost none and solved 75.6%, so truncation cannot account for its lower score with more room. All of these are single runs, and the largest limit was `max_tokens` set to 128,000.